**The trailing `*` in `subject_prefix`**

A trailing `*` is what turns `subject_prefix` into a prefix match. In a Workload Identity Federation rule on Claude Platform, `subject_prefix` is compared with the JWT's `sub` (subject) claim. For example, `build-*` accepts the subject `build-42`, while `build-` without the asterisk accepts only the exact subject `build-`. The comparison is case-sensitive in both forms, so `Build-42` does not match `build-*`.